**Dense prose: how Claude Fable 5.1 compares with Claude Fable 5**

Dense prose, in the case of Claude Fable 5.1, has two visible signs: sentences that run longer and text with fewer paragraph breaks than Claude Fable 5 would produce. It appears in some cases, not in every response. Word choice is a separate matter, and there Claude Fable 5.1 does well, since its writing contains few stock phrases and little unexplained jargon.